A veteran account executive knows how to read a skeptical customer but can't write that instinct down for new hires. Britt DeJohn, SVP of Operations at the automotive AI company Impel, posed the problem this way in Anthropic's case study: "How do you encode in-the-room judgment that veteran reps have developed through years of experience?" Impel's answer is a dealer roleplay agent that lets its 150+ customer-facing reps practice hard conversations in advance. Every dealer-facing call at Impel is recorded, and Claude worked through that archive to build the training, digging through more than 150 thousand Gong call recordings and Impel's entire Salesforce instance. Chief of Staff Benjy Kest described it as "an amount of data that no team of even 20 humans could reasonably get through in two months."